**Send first and then listen, or listen first? Python SDK, Claude Managed Agents.**

Listen first. The pattern that replaces a Messages API loop in Claude Managed Agents (beta) opens the session's event stream, then sends the task from inside the `with` block:

```python
with client.beta.sessions.events.stream(session.id) as stream:
    client.beta.sessions.events.send(
        session.id,
        events=[{"type": "user.message", "content": [{"type": "text", "text": task}]}],
    )
    for event in stream:
        if event.type == "session.status_idle":
            break
```

`session` is the result of `client.beta.sessions.create()`, and `task` is the text you want the agent to work on. It travels as a `user.message` event whose content is a text block. The `for` loop then reads events until `session.status_idle` arrives, which the session emits when the agent has nothing more to do.